**Q: I keep seeing Mintlify mentioned alongside Claude. What is it, and what does it use Claude for?**

Mintlify is a developer documentation platform whose customers include Coinbase, HubSpot and Perplexity. According to Anthropic's Mintlify case study, the company uses Claude in three places. The first is an AI documentation assistant that answers developers' questions on customer documentation sites. The second is an automated agent that keeps customers' docs synchronized with changes in their code. The third is internal: Mintlify's own engineering team uses Claude Code for daily development. Two of the three uses serve Mintlify's customers, and the third serves Mintlify's engineers.